The IT lead at a small accounting firm has read that companies can now hand identical MCP servers to everyone who uses Claude Code. Before planning a rollout, she needs to know whether her firm's plan qualifies and whether this is her job or something each employee sets up.

The feature is Claude Code's `managedMcpServers` managed setting, which provides HTTP or SSE MCP servers to every user in an organization. Claude's changelog lists it for IT and admins, so it belongs to people in her role rather than to individual users. It is listed for three account types: Team, Enterprise and API. Her first step is to confirm that the firm's account is one of those three. If it is, she can configure `managedMcpServers` so that all Claude Code users receive the same servers.